A developer at a weather data company lost the token for an outside analytics service. Claude still uses that service from Slack, so the developer hopes to pull the token back out with a script.

That plan can't work. The token is stored as a credential in a Claude Tag Bundle, a named set of access that is attached to Slack channels or workspaces. The Claude Tag API (beta, Claude Enterprise organizations only) has no endpoint that returns a credential's secret. Listing or retrieving Bundles gives fields such as `id`, `display_name`, `description` and `instructions`, and the `read:claude_tag` scope doesn't unlock secrets.

The API does let a developer change a Bundle's credentials for outside services, using a key with `write:claude_tag`. The secret itself has to come from somewhere other than Claude Tag, so a Bundle can't serve as a backup copy.